If an organization had Anthropic's Compliance API turned off for a period, attestation changes from that period never show up afterward as activities. The same holds for changes that predate the start of Security posture recording for that organization, and on rare occasions any other change can go unrecorded. Silence in the Activity Feed is therefore no proof of an unchanged state. To see where controls stand now, query the Security posture results endpoint, keeping in mind that a control named in an activity may be missing from it.